# Side by side: the Console path and the Admin API path

Two routes lead to a working Google Cloud Storage bucket for customer-owned storage in Enterprise Frontier Safeguards (beta). Both pass through the Claude Console for the Terraform file, and both share a middle stretch.

| Stage | Claude Console path | Admin API path |
| --- | --- | --- |
| Name for Anthropic's record of the bucket | Storage destination | External Storage |
| Declaring the bucket | **Connect storage** dialog | Registration request |
| File to download | `customer-bucket-setup-gcs.tf` | `customer-bucket-setup-gcs.tf` |
| Build | `terraform init`, `terraform apply` | `terraform init`, `terraform apply` |
| Pause | 10 minutes for the grants | 10 minutes for the grants |
| Finish | Click **Test setup**, wait for **Ready** | Activate the bucket |

The first row holds two labels for a single object. Registering through the API writes that record on Anthropic's side and leaves Google Cloud untouched. The record exists so that the Console knows your values and can fill them into the Terraform commands it displays.

A scripted setup therefore still includes one visit to the Console, between registration and the apply:

1. Open the **Data retention** page and select **Organization** at the top. Confirm that you are in the Anthropic organization that registered the bucket.
2. Click **Finish setup** next to the registered bucket.
3. Select **Terraform** and enter the Google Cloud project's ID.
4. Save `customer-bucket-setup-gcs.tf` into an empty folder, and run the setup commands from that folder.

The API order is fixed: register, download, apply, wait, activate. While the dialog is open, copy the apply command and plan to keep the folder. Once the test passes (Console path) or the bucket is activated (API path), the command is no longer displayed.